REVIEW.md in anthropics/anthropic-sdk-java includes, among its repository-specific rules, two Important findings. One is a new entry in `config/detekt/baseline-*.xml` for code the diff adds. The other is a field read by name out of a `JsonValue` when a generated accessor returns that field. The rule names three routes for such a read:

```java
_json()
asObject()
JsonValue.from(model)
```